**Isn't the score enough to show my feature works?**

*I told my Claude agent to write out a plan file before answering, and I'm hill-climbing the eval. My belief was that a better score proves the instruction took effect.*

The score answers only one of two questions. "Did it help?" is what the score measures. "Did the mechanism engage?" is separate and needs a leading indicator: a count of how often the mechanism fired. For you, that is how often the agent produced the plan file. For other changes it could be how often the agent wrote to memory or called the tool.

Give that rate its own column, distinct from the score, and track it each round so the two can be read side by side.